Data retention for Claude Opus 5.6 on Amazon Bedrock is the first thing to look up when planning Enterprise Frontier Safeguards (EFS), in beta there, for that model. The lookup belongs ahead of setup because its result can change the work. Should AWS confirm that zero data retention is on for Claude Opus 5.6, no Amazon S3 bucket is needed for it. Other models don't inherit that result, so ask AWS before using them without a bucket.